# Comparing the Analytics and SEO Connectors of Anthropic's Marketing Plugin

Three of the connector categories in the marketing plugin of anthropics/knowledge-work-plugins have overlapping product lists: Product analytics, Marketing analytics and SEO. A connector category is a kind of tool that the plugin's files name with a placeholder starting with `~~`. For each one, the plugin lists the MCP servers it includes and other products that can fill the same role.

| | Product analytics | Marketing analytics | SEO |
|---|---|---|---|
| Placeholder | `~~product analytics` | `~~marketing analytics` | `~~SEO` |
| Included | Amplitude | Supermetrics | Ahrefs, Similarweb |
| Other options | Mixpanel, Google Analytics | Google Analytics, Mailchimp, Semrush | Semrush, Moz |

## Where they differ

The included servers do not overlap. Amplitude is the one included server for product analytics, and Supermetrics is the one included server for marketing analytics. SEO is the only category of the three with two included servers, Ahrefs and Similarweb.

Among these three categories, some alternatives appear only once. Mixpanel is named only for product analytics, Moz only for SEO, and Mailchimp only for marketing analytics.

## Where they overlap

Google Analytics is listed as an alternative for both kinds of analytics, next to Mixpanel under `~~product analytics` and next to Mailchimp and Semrush under `~~marketing analytics`. Semrush links a different pair: it is an option for `~~SEO`, alongside Moz, and also for `~~marketing analytics`. Neither Google Analytics nor Semrush is an included server in any of the three categories.